A teacher whose lesson package has no student handout, for instance because the lesson is oral, is meant to be told that in plain words once the documents are created. Likewise, a teacher whose documents could not be made at all is meant to hear about the failure, and a quiet switch to chat text is ruled out. Both instructions to Claude come from Step 5b of `k12-lesson-plan-creation`, an Anthropic agent skill for K-12 teachers.